To illustrate how an agent on the Claude API combines tools, Claude Academy gives Claude three small date-handling abilities. Finding out today's date and the time is done by `get_current_datetime`. Moving a given date forward by some amount of time is the job of `add_duration_to_datetime`. Scheduling a reminder at a particular time belongs to `set_reminder`. Individually these tools are simple, and Claude chains them for larger requests.